**Paying full price for work nobody is waiting on**

Every weekend, a secondhand bookshop marketplace asks Claude to assign genre tags to the listings that sellers uploaded that week. The Java service loops over the listings and makes one live call each, although the tags are only needed by Monday. The monthly bill has become the team's main complaint.

The Message Batches API on Claude Platform suits this job. It takes ordinary Messages API requests and processes them asynchronously, at 50% of standard prices. The endpoint is `POST /v1/messages/batches`, which the Java SDK reaches through `client.messages().batches().create(...)`.

The trade is immediacy: the service submits the listings, checks back later and collects the answers. Most batches finish within 1 hour, and the maximum is 24 hours. A Saturday submission therefore gets the tagging done for half the standard price.